After `client.beta().sessions().create(...)` returns in the Java SDK, `session.id()` gives the ID of the new Claude Managed Agents (beta) session. Adding that ID to the end of `https://platform.claude.com/workspaces/default/agents/sessions/` yields the session's trace URL:

```java
System.out.println("Session ID: " + session.id());
System.out.println("Trace: https://platform.claude.com/workspaces/default/agents/sessions/" + session.id());
```

The word `default` in the path fits an API key in the Default workspace. For a key in any other workspace, put that workspace's ID in its place.